**Design note: how browsing works in Claude Cowork**

Two browsers can carry Claude's web activity in Cowork on Team and Enterprise plans: the built-in browser that ships inside the Claude Desktop app, and the user's own Chrome browser driven through the Claude in Chrome extension. Organizations may enable either, both, or neither. Their requirements differ. The built-in browser works only while Claude Desktop is open and online, and Claude in Chrome works only where the extension is installed in the user's browser.

Their protections do not differ. Each runs a blocklist for high-risk sites and a safety check on every action. The checks are automated and can see the latest screenshot. Anthropic can keep a copy of that screenshot in its record of the check, whichever browser is in use.

The origin of browser traffic is easy to misjudge when cloud sessions are involved. A session in the cloud runs its task on Anthropic's infrastructure rather than on the member's machine. That arrangement lets work continue across desktop, web, and mobile, and it lets scheduled tasks run with the laptop closed and no device online. Browser traffic, however, comes from the user's machine, where the desktop app runs. A site operator sees requests that look like traffic from that device, and this holds even when the person is steering the session from the web or from a phone.